An executive assistant is arranging a dinner and needs two things: the memo her boss mentioned last spring, and the names of the right contacts and colleagues to invite. The Metal listing in the Claude marketplace shows tools for both jobs. For documents there are two, `search_documents` and `get_document`. For the guest list there are six, in three pairs: `search_people` and `get_person` for people, `search_users` and `get_user` for users, and `list_teams` and `get_team` for teams. People and users are thus handled by separate tools in Metal, and teams come with a list tool where the other two come with a search tool. These match two uses in Metal's description, inspecting source documents and mapping contacts, both carried out while respecting each user's Metal permissions.